# Worked example: one incognito chat on a Claude Team plan

Priya works at a company on the Claude Team plan. She uses Claude's memory, has set up a custom style and personal preferences in her profile, and has the monthly recap. She wants fresh ideas for a workshop title, without Claude drawing on what it remembers of her earlier brainstorming.

She starts a new chat outside of any project and clicks the ghost icon in the upper right corner. The screen gains a black border, and an "Incognito chat" label appears in the upper left corner. She is now in a temporary conversation that won't be saved to her chat history.

Here is what happens to each kind of information:

- **Memory going in.** Starting the incognito chat doesn't use Claude's existing memory, which gives Priya the clean start she wanted.
- **Memory coming out.** The titles she discusses won't be included in future memory entries.
- **Profile information.** Claude can access her custom styles and personal preferences inside the incognito chat. The mode does not shut these out.
- **Monthly recap.** The recap is designed to leave out incognito chats. Because Priya has the monthly recap, though, the time she has Claude open is still recorded, including the time in this chat.
- **Organizational exports.** Since she is on a Team plan, the conversation is included in the organizational data exports available to account Owners. The same would hold on an Enterprise plan.

Priya ends up with a brainstorm that is independent of memory and absent from her history, while her company's account Owners can still obtain it through an export.